A platform architect at a mid-sized company wants the database team to approve every change under the migrations folder, whatever an automated reviewer concludes about risk.

The CI README of the pull request review crew, the `pr-review-crew` quickstart in anthropics/claude-quickstarts, points to a GitHub feature for this. If the repository belongs to an organization, a ruleset's "Required reviewers" rule can ask a team for approvals on paths you choose. The README notes that this covers your critical areas without the crew.

The architect adds that rule for the migrations path and names the database team. It can sit alongside the crew's own check, `review-crew / people`, which in enforce mode counts approvals according to risk. The option depends on the repository belonging to an organization.